**What does a test file for a Claude Code mod look like?**

*Imports, shape, location?*

Import `expect` and `test` from `'claude-code/testing'`, then call `test` with a name and an async function that takes `$` and `on`. Inside, you fire the events that the mod's hooks handle and check what those hooks did. For a mod with a `/tally` command that counts tool calls, save this as `first-mod/tests/first-mod.test.ts`:

```typescript
import { expect, test } from 'claude-code/testing'

test('/tally reports the tool calls the mod has seen', async ($, on) => {
  on('tool.call', () => ({ result: 'ok' }))

  await $.tool.call({ tool: 'Bash', command: 'ls' })
  await $.tool.call({ tool: 'Read', file_path: 'README.md' })

  const answer = await $.command.run({ command: 'tally', args: '' })
  expect(answer.text).toBe('Claude has made 2 tool calls since this mod loaded')
})
```

Running `claude plugin test` from the `first-mod` directory executes it. Mods need Claude Code v2.1.287 or later.